**Getting a second look when no colleague is around**

It is late, and Obinna is the only developer at a small nonprofit. Claude has finished changing the donation form, he has skimmed the edits, and he would like another pass over them before he commits. Nobody else can read the code tonight.

In Claude Code Desktop, the Code tab of the Claude desktop app, Claude can review the changes itself. He enters this command in the prompt box:

```
/code-review
```

The command complements his own review. For that, he clicks the indicator that appears after Claude edits files, such as `+12 -1`, which opens the diff view, where he can go through modifications file by file and comment on specific lines. With `/code-review`, Claude does the reviewing. The Code tab requires a Pro, Max, Ultra, Team, or Enterprise subscription.